**Q: Blast radius and observability for AI agents: how does Anthropic judge each?**

These are the third and fourth questions in Anthropic's four-question agent risk framework, described by Deputy CISO Jason Clinton in his CISO's guide to agentic AI. For blast radius if an agent is misaligned, the quick calculation is scope times severity. Scope asks whether the bad actor or alignment incident had access to one file or to the whole organization. Severity asks whether the result would be an anomaly, an annoyance, a data exposure or a true incident. For observability, the reviewer asks whether agent actions can be told apart from user actions, and whether the activity lands in the SIEM, the security information and event management system.